**Q: If I shorten `ant` CLI errors down to the message, do I lose the HTTP status and the URL that failed? I need those for debugging.**

You keep them. The request line is printed first even when `--transform-error error.message --raw-output` is set. Here is a lookup for an ID that no agent has:

```bash
ant beta:agents retrieve --agent-id agent_011CZZVDfwpymJkThABEftc3 \
  --transform-error error.message --raw-output
```

```text
GET "https://api.anthropic.com/v1/agents/agent_011CZZVDfwpymJkThABEftc3": 404 Not Found
Agent not found.
```

Line one carries the method, URL and status, and line two is the unquoted `error.message` field. Both lines go to stderr, and the command exits with code 1.